A packaging line went down twenty minutes ago, and the night-shift supervisor asks Claude what is wrong. The only maintenance data on hand is the file that gets exported once a night. How far can she trust it?

According to the `breakdown-diagnosis` skill of Claude for Manufacturing, freshness is what really changes when no connector to a CMMS, the maintenance management system, is live. The skill puts it this way: "A breakdown is a real-time event and a nightly export is not." For a machine that has just stopped, the most recent tickets, which are often the most relevant ones, are not in the data yet.

The skill therefore tells Claude to say so rather than let the history look current. The supervisor should expect the diagnosis to state that the latest tickets for her line may be missing.